A local redirect URI is an option for desktop and CLI apps that complete Sign in with Claude (beta) on the device that started it. When the CLI runs over SSH, have the user forward that URI's port. Mobile apps have a different option: their own HTTPS redirect URI that opens the app. Should that HTTPS URI open in a browser instead of the app, the server behind it must discard the code and redirect to an error page.